**Issuer and audience both match, and my App Service app still can't exchange its managed identity token with Anthropic. What's left?**

Look at how long the token lives. Azure managed identity tokens can have as much as 24 hours between `iat` and `exp`, and the Anthropic federation issuer rejects tokens whose lifetime exceeds its `max_jwt_lifetime_seconds`. Both starting values fall short: the issuer's 1-hour default, and the `7500` that the Claude Console's **Connect workload** wizard sets. Edit the issuer on the **Issuers** tab of the Workload identity page, or through the Admin API, so it reads:

```json
{
  "name": "azure-prod-tenant",
  "issuer_url": "https://login.microsoftonline.com/<TENANT_ID>/v2.0",
  "jwks": { "type": "discovery" },
  "max_jwt_lifetime_seconds": 86400
}
```

A longer accepted lifetime keeps a leaked Entra token exchangeable for longer. If one leaks, disable the federation rule.